The grant in Claude Managed Agents workload authorization grants (beta, available by request) is a JSON Web Token (JWT) with a short lifetime. It identifies two things: an agent and the organization that the agent belongs to. Its format is based on the Workload Authorization Grant draft specification, draft-carleton-workload-authz-grant, at https://datatracker.ietf.org/doc/draft-carleton-workload-authz-grant/. Tokens from Claude Tag are a separate case, because they use a different format and fail the verification checks defined for Claude Managed Agents grants.